**Which Go package do I import to reach the Google-managed Claude models on Google Cloud?**

For Claude Models on Google Cloud (Google managed), the Anthropic Go SDK provides the `vertex` package:

```go
import "github.com/anthropics/anthropic-sdk-go/v2/vertex"
```

It offers two functions, and you use one of them:

* `vertex.WithGoogleAuth(ctx, region, projectID)`
* `vertex.WithCredentials(ctx, region, projectID, creds)`

Both take a context, a region and a project ID. The second has one more argument, `creds`, for passing credentials.

Check which offering you're on before importing, because there are two with similar names. The `vertex` package serves the Google managed one. Claude Models on Google Cloud (Anthropic managed) uses a separate package, `github.com/anthropics/anthropic-sdk-go/v2/googlecloud`, whose client is in beta.